**Dashboard specification: panels for server-side fallback traffic**

*Scope.* The dashboard covers Claude API requests that use server-side fallback, the beta feature (header `server-side-fallback-2026-07-01`) that retries a refused request on another model. An attempt is one model's try at a request.

**Panel 1: tokens by model.** Data comes from `usage.iterations`, which records each attempt. The top-level `usage` is unsuitable, since it describes only the attempt behind the returned message and never merges counts from different models. The Python ingestion step, given the parsed response body, is:

```python
rows = [
    (it["model"], it["type"], it["input_tokens"], it["output_tokens"],
     it["cache_read_input_tokens"], it["cache_creation_input_tokens"])
    for it in body["usage"]["iterations"]
]
```

**Panel 2: declines by category.** For each declined attempt, the category is taken from `trigger.category` on the `fallback` block that follows it. The panel separates declines with zero output, because those are billed only in the billed categories.

**Panel 3: streamed handoffs.** A caption must explain that in a stream, whatever the first model wrote is counted as its output tokens and once more as the fallback model's input tokens. Ingestion keeps both figures and does not deduplicate them.

**Panel 4: cache counts on fallback attempts.** Fallback credit is applied by the API without any action from us. It has to be read from the cache fields: on the fallback attempt's entry it shows as cache reads where cache writes would otherwise be. No alert fires when credit is absent, for two reasons. The credit can be zero, and a turn served by sticky routing, which skips the first model on later turns that keep `fallbacks`, receives none.